Oskar works on a game studio's codebase that isn't kept in a git repository. His team has a hook that sets up a separate working tree for each agent, and he wonders whether Claude Code's `/batch` command can run in his project anyway.

As of Claude Code 2.1.281, it can. The release improved `/batch` to run where a WorktreeCreate hook provides the agent worktrees, not only inside a git repository. The condition is that hook: outside git, a WorktreeCreate hook has to supply the worktrees the agents use. Since Oskar's team already has one doing that job, he can type `/batch` in his project. Running it inside a git repository continues to be the other supported case.